**Decision guide: which part of Plugin Management fits the request?**

Plugin Management is a Claude marketplace plugin, found at claude.com/marketplace/plugins/cowork-plugin-management, for organizations that want to create, customize and manage plugins suited to their own tools and workflows. The questions below sort common needs.

**Is the work within the plugin's scope?** According to its marketplace listing, Plugin Management covers configuring MCP servers, adjusting plugin behavior and adapting templates to match how a team works. A need of one of those kinds falls inside what the listing describes.

**Does a plugin need to be fitted to your organization?** Suppose a team has a Claude Code plugin and wants it to reflect the tools the team uses and the workflows it follows. That is the case for the `cowork-plugin-customizer` skill, which customizes a Claude Code plugin for a specific organization. It is meant for requests to customize, set up, configure or tailor a plugin, and for requests to adjust plugin settings.

**Is there no plugin yet?** A team that wants something new should look to the `create-cowork-plugin` skill. It walks users through making a plugin from scratch, inside a cowork session. It applies when someone wants to create, build, make, develop or scaffold a plugin.

As an example, "tailor this plugin to our workflow" matches `cowork-plugin-customizer`, whereas "help me scaffold a plugin" matches `create-cowork-plugin`.